**First sign-in to Claude Desktop with Claude for Government**

*It's installed and I'm staring at the first screen. What are the steps, and what is this code for?*

That is a pairing code, which you compare between the app and your browser. The sequence goes like this:

1. Select **Sign in with your organization**. Claude shows the code and opens your browser.
2. In the browser, enter your work email and select **Continue**.
3. Sign in as you normally do at your agency.
4. Read and acknowledge the system-use notification.
5. Check that the browser's code matches the one in Claude, then select **Approve**.
6. Return to Claude. If it asks you to confirm the account, make sure the email address is yours and select **Continue**.